**Is there a downside to exporting my custom `ant` headers once per terminal? And how would I check what actually gets sent?**

The downside is reach. Once `ANTHROPIC_CUSTOM_HEADERS` is exported, other programs in that terminal that read the variable send the same HTTP headers. Claude Code is one of them, and so are programs that use the SDK.

To set the variable for a single `ant` command, write it in front of the command. Adding `--debug` shows the headers that the command sends, printed to stderr with API keys redacted:

```bash
ANTHROPIC_CUSTOM_HEADERS="X-Team: docs" ant --debug models list
```

The variable, which holds one `Name: value` header per line, needs the latest version of the `ant` CLI and is ignored on Claude Models on Google Cloud (Anthropic managed).